A strength-training tracker has Claude ask for two set counts to be added. The Go developer reached into the tool call's input expecting ready-made numbers and found that there were no fields to read.

On a tool call in the Claude Go SDK, `block.Input` is a `json.RawMessage`: unparsed JSON, not a decoded value. A manual tool loop does the decoding itself. After a type switch on `block.AsAny()` yields the `anthropic.ToolUseBlock` variant, `variant.JSON.Input.Raw()` returns the raw JSON string to unmarshal:

```go
var in struct {
    A int `json:"a"`
    B int `json:"b"`
}
if err := json.Unmarshal([]byte(variant.JSON.Input.Raw()), &in); err != nil {
    log.Fatal(err)
}
```

The string is converted to `[]byte` for `json.Unmarshal`. From there, `in.A` and `in.B` are ordinary Go integers that the tracker can add.